After a mid-March reorganization, an HR analyst at a manufacturer wonders where an employee's Claude use is counted now that he has moved from sales to marketing. She expects it all to follow him to the new team.

The Claude API's Get Activity Summaries endpoint (`GET /v1/organizations/analytics/summaries`) works differently. When a request carries `filter[]=rbac_group_id:{id}`, which scopes it to an RBAC (role-based access control) group, the whole day series is re-aggregated from member-level activity. It matches users who held the group at any point during each UTC day, a rule called time-of-usage attribution. His activity on the earlier days counts toward the sales group. On a UTC day when he held both groups, he matches either filter. The endpoint requires a Claude Enterprise plan and an API key with the `read:analytics` scope.